Duplicate contacts, duplicate deals, overlong activity bodies, empty HubSpot portals, premature deal stage changes and overwritten next steps are all ways an assistant can damage a small business's CRM records. Anthropic collects these as the situations most likely to yield bad CRM data and pairs a Bad example with a Good one for each. The collection is the gotchas file of `crm-autopilot`, a skill in the small-business plugin found in the anthropics/knowledge-work-plugins repository.